**Dispatcher limits on freeing volumes**

The dispatcher in self-hosted Claude Managed Agents on Kubernetes deletes the `/workspace` volumes of sessions, but it pauses that work in two situations: when it can't reach your server, and when the server refuses its environment key. During either one, no volume is freed. A separate limit comes from the storage class. If its reclaim policy is `Retain`, the disk and the files on it remain after any deletion, and uninstalling doesn't remove them either.